Whether an unsubscribe sticks, whether each person gets only one offer, and whether a welcome series arrives on time are all questions about an app's marketing and offer emails. Welcome coupons with checkout and consent rules by country are on the same list. The Claude marketplace plugin Proxy Mail QA tests these areas with the skill called `marketing-email-testing`.